Holding an event back is how the Compliance API Activity Feed reacts when a fault keeps it from obtaining the event's position in the beta Access Transparency transparency log. The event is already in the log, since appending precedes serving for an enrolled organization whose log exists. After remediation it shows up on the feed together with its position. An event from such a period is therefore not expected to arrive without `transparency_log_leaf_index`.